# Design note: user turns in a coding product built on Claude Sonnet 5

**Context.** Coding agents built on the Claude API come in two broad shapes. An autonomous, asynchronous agent receives a single user turn and works from it. An interactive, synchronous agent goes back and forth with a person over multiple user turns. With Claude Sonnet 5, token usage and behavior can differ between the two, so the shape of the product is a performance and cost decision as well as an interface decision.

**Decisions.** Three choices aim at maximizing performance and token efficiency together:

1. Run Claude Sonnet 5 at `xhigh` or `high` effort. Effort is the parameter that trades capability against token spend; `high` is the default on this model, and `xhigh` is the level recommended for the hardest coding and agentic work.
2. Add autonomous features, such as an auto mode.
3. Require fewer human interactions from the user.

**Consequence for the first turn.** When the user speaks less often, the opening message has to carry more. It should state the task, the intent behind it, and the relevant constraints. A clear, accurate, well-specified description given upfront helps Claude Sonnet 5 work with the most autonomy and intelligence while keeping down the extra tokens that follow user turns.

**Rejected alternative.** One option was to let users begin with a vague line such as "fix the search page" and supply details one message at a time. Ambiguous or underspecified prompts that arrive progressively across several turns tend to lower token efficiency on Claude Sonnet 5, and sometimes performance too. The task entry screen therefore asks for three things before the agent starts: what should be done, why it is wanted, and which limits apply.